**Q: What tool prefix do the Agent SDK workshop agents use? Same one everywhere?**

It differs between the guided demo and the breakouts. The Python Claude Agent SDK names MCP (Model Context Protocol) tools `mcp__{server_key}__{tool_name}`, where the server key is the dict key in `mcp_servers={...}`.

In the guided demo of Anthropic's anthropics/agent-sdk-workshop repository, the server key is `"research"`. It is set in `build_options()` in `agent.py`, so the demo's tools are named `mcp__research__*`.

In the breakouts, the server key matches the category name. The `"support"` category, for example, gives `mcp__support__*`. Entries in `allowed_tools` need the prefix of the agent you are working on, or you may see "Tool 'mcp__X__Y' not found".